**Which imports does a streaming Claude call need in Java?**

The answer follows from the client that makes the call. In the Anthropic Java SDK, every piece of a streamed message is a `RawMessageStreamEvent`, found in `com.anthropic.models.messages`. The object that carries those pieces comes from `com.anthropic.core.http`. Code on a synchronous client imports `StreamResponse` from that package, while code on an asynchronous client, such as one reached through `client.async()`, works with `AsyncStreamResponse`. One method name, `createStreaming`, produces both.

```java
// Synchronous: StreamResponse<RawMessageStreamEvent>
client.messages().createStreaming(params);

// Asynchronous: AsyncStreamResponse
client.async().messages().createStreaming(params);
```